**Q: Where do I configure features like chat and backgrounds in Zoom's prebuilt video UI? Also, I heard recording and captions are paid. Is that so?**

You heard correctly: in the Zoom Video SDK UI Toolkit, recording and captions are paid features. Feature configuration lives in the `featuresOptions` structure. According to the ui-toolkit skill of the Zoom plugin in Anthropic's knowledge-work-plugins repository, it covers audio and video options, chat, users, settings, virtual background, theme customization and view modes, along with recording and captions. In the skill's minimal example, `featuresOptions` sits inside the config passed to `joinSession()` and turns on video and audio:

```javascript
featuresOptions: {
  video: { enable: true },
  audio: { enable: true }
}
```